**My worker loop calls `client.beta.environments.create` right before every new Managed Agents session. I figured that's required for isolation. True?**

No, you can move that call out of the loop. In Claude Managed Agents (beta), an environment defines the sandbox configuration where your agent runs. You create it once, keep its ID, and reference that ID whenever you start a session. Multiple sessions can share it.

Isolation comes from the session: each one gets its own sandbox, a fresh Linux container, even when they all name the same environment. In Python, with `agent` and `environment` created earlier:

```python
first = client.beta.sessions.create(agent=agent.id, environment_id=environment.id)
second = client.beta.sessions.create(agent=agent.id, environment_id=environment.id)
```

Those two sessions share a configuration but run in separate containers.